Stale or redundant files piling up in an agent's stored notes are the signal to add a reminder to the prompt. One suitable reminder reads: "Note: when editing your memory folder, always try to keep its content up-to-date, coherent and organized. You can rename or delete files that are no longer relevant. Do not create new files unless necessary." Until clutter shows up, the reminder is a repetition. The instruction to keep the directory tidy already reaches Claude through the tool description of the Claude API memory tool, type `memory_20250818`.